An mcp_toolset configuration refers to an MCP server by that server's unique name. For a Managed Agents agent on Amazon Bedrock, the name is stored as `name` beside the gateway's ARN, `gateway_arn`, inside an `aws_agentcore_gateway` object. One such object describes each server the agent connects to, and the Anthropic Terraform provider lists them under `mcp_servers` on the `anthropic_beta_bedrock_agent` data source.

```hcl
data "anthropic_beta_bedrock_agent" "lookup" {
  agent_id = "<agent ID>"
}

output "first_gateway_arn" {
  value = data.anthropic_beta_bedrock_agent.lookup.mcp_servers[0].aws_agentcore_gateway.gateway_arn
}
```